**Effort is the cost and latency lever when thinking is always on**

`output_config.effort` is the Claude API setting to lower when a model's thinking is always on and the goal is less cost or latency. The value `low` minimizes thinking:

```json
{"output_config": {"effort": "low"}}
```

Effort does this job because `thinking: {"type": "disabled"}` isn't available on these models; sending it produces a 400 `invalid_request_error`. No setting is needed to hide the thinking text, since always-on models omit that text by default.